**Names, headings and announcements for screen reader users of Claude Code**

Names, headings and announcements were added to seven parts of the Claude Code panel in VS Code to support screen readers. Menus and dialogs received them, along with the agent map, plugins, attachments, session lists and permission cards. This accessibility work reached the VS Code extension in Claude Code version 2.1.333.